**Q: We're a SolidWorks shop. I assume Claude for Manufacturing switches to another CAD connector when Fusion isn't there?**

It doesn't. The Claude for Manufacturing plugin has no fallback CAD backend. Fusion is the only one it reaches today, and no connector currently reaches SolidWorks, Creo, NX or Inventor.

A plant on any of those four systems runs the paths that need no CAD. One example is in `rfq-to-quote`: when Fusion is not connected, the skill reads a customer's STEP file as text, labelled unverified, or takes a hand-entered feature list. The plugin's CAD adapter is written so that a second connector could be added later as an implementation instead of a rewrite, but none exists for those systems at present.